A logistics startup submitted a large overnight job to classify delivery complaints. The submission was accepted without complaint, but the next morning the results were full of errors caused by one malformed field in the request template.

This follows from how the Message Batches API on the Claude API checks input. Each request in a batch carries a `params` object with standard Messages API parameters, and the API validates that object asynchronously. Validation errors come back only when processing of the entire batch has ended. A successful creation response therefore says nothing about whether each `params` object is well formed.

The fix is to verify the request shape with the Messages API first. The developer sends one representative set of parameters as an ordinary Messages request, corrects whatever is wrong, and then builds the full batch from that shape.